**Get Skill on Microsoft Foundry**

Get Skill on Microsoft Foundry retrieves a single skill by ID from the caller's Foundry resource. The resource name forms the subdomain of `services.ai.azure.com`, and the path begins with `/anthropic` before `/v1/skills/` and the skill ID. The request authenticates with an `api-key` header that holds the value of `ANTHROPIC_FOUNDRY_API_KEY`.

```bash
curl https://$ANTHROPIC_FOUNDRY_RESOURCE.services.ai.azure.com/anthropic/v1/skills/$SKILL_ID \
    -H 'anthropic-version: 2026-10-21' \
    -H "api-key: $ANTHROPIC_FOUNDRY_API_KEY"
```